**`client.beta.environments.create` for repository skills**

`client.beta.environments.create` in the Anthropic Python SDK creates an environment for Claude Managed Agents sessions, under the beta `managed-agents-2026-04-01`. Setting the config type to `anthropic_cloud` makes it Anthropic-hosted, the only kind where skills are discovered from a mounted GitHub repository's `.claude/skills/` directory. The example also uses unrestricted networking.

```python
import anthropic

client = anthropic.Anthropic()
env = client.beta.environments.create(
    name="repo-skills-demo",
    config={"type": "anthropic_cloud", "networking": {"type": "unrestricted"}},
    betas=["managed-agents-2026-04-01"],
)
```